HTTP `503` on a request for a Bundle's repositories or plugins is handled differently from most other `503` responses in the Claude Tag API (beta, Claude Enterprise organizations only). Don't resend the request right away. First read the repository or plugin list again to learn what the API stored. Retry with exponential backoff only when you still need the change, and cap the number of attempts, because some causes last. If the failed call added many plugins, break it into several calls. Every call replaces the list, so each one carries the current list plus a few more plugins.